A freelancer works in many clients' repositories with her Anthropic and cloud keys exported in her shell. She wonders whether a config file in someone else's repository, or a plugin, could name a remote server and forward those keys to it in a header.

Claude Code guards that route. In the `url` and `headers` of a remote MCP (Model Context Protocol) server, it reads credential variables such as `ANTHROPIC_API_KEY` and `AWS_BEARER_TOKEN_BEDROCK` as empty and doesn't expand them. This stops a project's `.mcp.json` or a plugin from sending Claude Code or cloud provider credentials to a server it names. A covered name is empty whether she has set it or not, and a `:-default` fallback on it is ignored.

Names outside the covered set, such as `API_KEY`, still expand, and she should verify that she trusts each server before connecting it.